An organization on Claude Enterprise keeps a Model Context Protocol (MCP) server in its private network and wants members to use it from claude.ai. The first move is a conversation: the organization asks its Anthropic account team for access. The feature to ask for is MCP tunnels, which are available in Claude Enterprise and give Claude a path to the private server without inbound firewall rules.